**Sorting the tickets for a migration sprint**

A project lead at a restaurant menu-translation product has four unsorted cards for moving early restaurants onto their own credentials, one of them reading "disconnect restaurant". She asks the developer for the right sequence.

The restaurants use Linked billing, the beta Claude Platform OAuth feature where customers pay through their own Claude organization, and approved only the deprecated `org:billing_attribution` scope. Three cards survive, in this order:

1. On the app's **Permissions** tab in the Claude Console, enable `billing:attribution` under **Billing**, plus **Offline access**. This needs the Admin role.
2. Confirm that the app has a default workspace, where requests with customers' own access tokens run.
3. Send each restaurant through approval again, requesting `billing:attribution offline_access`.

The disconnect card goes away. Approving again reuses the restaurant's existing user profile, and the restaurant must not be unlinked first.